**Moving a workload to Claude Platform on AWS**

*We're shifting from Claude Platform to Claude Platform on AWS and keeping Enterprise Frontier Safeguards. Someone told me the AWS version holds the sealed prompts for a different length of time. True?*

No, the limit is the same. On Claude Platform on AWS, the retention period for Sealed Safety Data is up to 28 days after you send the request. Claude Platform and Claude Models on Google Cloud (Anthropic managed) have that same limit of up to 28 days.

Sealed Safety Data is the category holding prompts, responses, and model reasoning, encrypted in Anthropic's format, and Enterprise Frontier Safeguards (EFS) stores it in a bucket in your own cloud account. The 28-day figure covers that category. EFS is in beta and is available under your agreement with Anthropic.